**What exactly does `GetWebIdentityToken` hand back?**

*Experienced with IAM, new to this call. I assumed it returned temporary AWS access keys. How would those help with the Claude API?*

It returns something different. The AWS STS `GetWebIdentityToken` API gives you an OIDC token, signed by AWS, that asserts the caller's IAM identity. In Workload Identity Federation, that signed token is what your workload exchanges to authenticate to the Claude API.

The call runs on the workload's ambient AWS credentials, meaning the ones it already has in its environment. For that reason you don't need a separate design per compute service: the same Claude API integration covers Lambda functions, EC2 instances, ECS tasks, and EKS pods.